**Writing an entry that fetches its own token**

Lena, a backend developer, is adding her team's formatting plugin to a Claude Code marketplace. The plugin is a zip in a private registry, and she has a script that produces a download token. She is unsure where the script's path belongs and whether the entry needs anything else.

The field is `headersHelper`, a command whose JSON output Claude Code sends as headers (v2.1.238 or later). It sits beside `source` in the plugin's `marketplace.json` entry, not inside the `source` object. Claude Code also requires every entry that sets `headersHelper` to declare `"strict": false`. Lena's finished entry:

```json
{
  "name": "my-plugin",
  "strict": false,
  "source": {
    "source": "archive",
    "url": "https://registry.example.com/plugins/my-plugin-2.1.0.zip"
  },
  "headersHelper": "/opt/bin/mint-registry-token.sh"
}
```

Here `name`, `strict`, `source` and `headersHelper` are all top-level keys of the entry.